**Routing Claude-issued assertions to the right tenant**

The service behind an MCP server can route an identity assertion to an organization's tenant when the assertion carries that tenant's ID. Claude-issued auth, the "claude" mode of enterprise managed authorization (auto-connect), includes the ID that an administrator typed into the Tenant ID field of the server's setup. Other modes never have one, and an unset ID is logged as null. The Claude Compliance API (`GET /v1/compliance/activities`) exposes the value after each change as `partner_tenant_id` on `mcp_server_managed_auth_updated` activities.